Switching a self-hosted Claude Managed Agents server to new file storage leaves existing files where they are. If the deployment moves from one bucket to another, for example, files saved before the change remain in the first bucket. The rule for the preview Files API is that files stay in their first file store, so the old store needs to be kept after the switch.